**Q: How big is the database behind the Lusha plugin for Claude? I want actual numbers before I pitch it to my manager.**

Lusha's Claude marketplace listing gives three figures: 515M+ verified contacts, 29M+ companies and 26 dated buying signal types. It describes Lusha as a business contacts database and sales intelligence platform. The buying signals are events such as funding rounds, hiring surges and leadership moves, each with a date attached. When you pass these numbers to your manager, present them as Lusha's own figures from its listing: more than 515 million contacts, more than 29 million companies, and 26 kinds of signal.